**A restarted Ruby worker rejoins its session: open, record, tail**

After a redeploy, a worker resuming a Claude Managed Agents (beta) session must avoid processing the same event twice. Order matters: connect live first so new events buffer, record the IDs of past events in a `Set` (`require "set"`), and finally read the buffer, dropping known IDs. While going through history, look for an `ask` (a call paused for approval) that has neither confirmation nor result, and answer it like any live pause. The methods are `stream_events` and `list` with `auto_paging_each`.

```ruby
stream = client.beta.sessions.events.stream_events(session.id)
known = Set.new
client.beta.sessions.events.list(session.id).auto_paging_each { |past| known << past.id }
stream.each { |event| puts event.type if known.add?(event.id) }
```